**Q: How does the Claude Code plugin for Claude for commerce know what design to follow, and what's inside it?**

Its reference is your clone of the Claude for commerce repository, the open-source blueprint for shopping and merchant agents. The plugin reads that clone while it builds an agent for your systems. Inside are four commands and six skills. The commands are `/scaffold-commerce-agent`, `/add-commerce-flow`, `/author-commerce-evals`, and `/review-commerce-agent`, and together they take you from nothing to a tested agent. The skills cover the architecture, prompt caching, UI as tools, trust and safety, evals, and merchant operations, and each loads when a Claude Code conversation matches it. The repository README explains installation.